building-apis is a skill in the Celigo plugin for Claude, and it is for building Celigo APIs. A Celigo API is a custom HTTP endpoint through which an external system can push data or query data synchronously, with Celigo integrations doing the work behind it. The plugin's marketplace listing names creating APIs and proxying authenticated requests among the occasions for using this skill.